Making a first QuickBooks API call involves an onboarding flow with several parts. A developer authenticates, selects a workspace, sets up an app, selects scopes, and sets up both OAuth and a sandbox. The flow also covers API discovery, endpoint details and generation of the first request. Guidance through all of these steps is what the Claude marketplace listing attributes to the Intuit Developer plugin.